**Q: How can I review Code Mode's JavaScript before Claude Code runs it?**

Add an `ask` rule for `REPL`, the tool that runs the code in this experimental feature. Save it in `~/.claude/settings.json`:

```json
{
  "permissions": {
    "ask": ["REPL"]
  }
}
```

The prompt that you get doesn't include the code. Before answering, press `Ctrl+O`, expand the **Code** row, and press `Ctrl+O` again to return. From the main conversation, that view doesn't show a subagent's code.

Read carefully in auto mode. If you approve there, the code starts even when the classifier would have blocked it, and its project edits and read-only commands run without a prompt. Remove the rule if Claude reports that the code can't start a subagent.